**I'm an Owner. Why can't I create an Analytics API key?**

*We're a Claude Enterprise organization on usage-based billing, and I hold the Owner role. I thought Owners could do everything related to analytics, so how do I get the Analytics API going?*

You need your Primary Owner for that step. Both the Owner and Primary Owner roles can change spend controls and access all analytics. The Analytics API, which brings those analytics into your own tools as data, is the exception: only the Primary Owner can turn it on and create its key.

As an Owner, you can still review usage and spend and adjust the spend controls yourself. Ask the Primary Owner to enable the API and create the key.